**Q: I just signed a new client and they don't have a brand vault in SearchAtlas yet. Can the SearchAtlas Toolkit still get them set up, or do I need the vault first?**

You don't need an existing vault. The `/onboard-client` command in the SearchAtlas Toolkit plugin, listed on the Claude marketplace, is a guided wizard for onboarding a new client into SearchAtlas, and it supports two paths. When a SearchAtlas brand vault (which holds a brand's data) already exists, the wizard can pull the full brand data from it automatically. Otherwise, it can build a brand vault from manual input, which is the path that fits your client.